**Writing an on-call runbook for stopped Managed Agents sessions. What action goes with each reason?**

*I want three lines that an operator can follow at 3 a.m.*

When a Claude Managed Agents (beta) agent stops and waits for input, the session emits `session.status_idle`. Have the operator read `stop_reason.type` on that event:

- `end_turn`: the agent finished its turn or was interrupted. Send a `user.message` once there is more work for it.
- `requires_action`: at least one tool call needs an answer, such as a custom tool call or a confirmation request. Answer each blocking call.
- `budget_reached`: the session's tracked list cost hit its budget. Change the budget or remove it, because sending events won't resume the session.